After each deployment, a freight-booking company wants a tiny check that sends one easy question to Claude and prints the answer in the pipeline log. Logging the whole response object buries the words the engineer wants to see.

With the Claude API TypeScript SDK the job has two parts. First, `client.messages.create` sends the request with a `model`, a `max_tokens` value and a `messages` array. Second, a loop walks through `response.content`, which is a list of content blocks, and prints only those whose type is `"text"`:

```typescript
import Anthropic from "@anthropic-ai/sdk";

const client = new Anthropic();

const response = await client.messages.create({
  model: "claude-opus-5-6",
  max_tokens: 16000,
  messages: [{ role: "user", content: "What is the capital of France?" }],
});

for (const block of response.content) {
  if (block.type === "text") {
    console.log(block.text);
  }
}
```

The `block.type === "text"` test is required: TypeScript reports an error on `.text` until the block has been narrowed that way.